**Q: Claude Agent SDK loop ended. How do I tell why?**

Read the `subtype` field on the `ResultMessage`. It is available in both the Python and TypeScript SDKs and is the primary way to check how the loop terminated:

- `success`: the loop ended. Check `is_error` and `stop_reason` to learn whether the task was finished.
- `error_max_turns`: the `maxTurns` limit was hit first.
- `error_max_budget_usd`: the `maxBudgetUsd` limit was hit first.
- `error_during_execution`: an error, such as a cancelled request, interrupted the loop.
- `error_max_structured_output_retries`: no valid structured output came within the configured retry limit. Either every attempt failed validation, or a model fallback retracted the completed output with no successful retry.